`future.exception()` is how Anthropic's Python async tool loop example learns that background work raised an error. When it returns something other than `None`, the loop builds a `tool_result` for the Claude Messages API with `"status": "failed"`. The content joins the package name, the exception's class name and its message. The example saves the package name with every running call so that a failed or stopped call can report it.

```python
error = future.exception()
if error is not None:
    results.append(
        {
            "type": "tool_result",
            "tool_use_id": tool_use_id,
            "content": f"{package}: {type(error).__name__}: {error}",
            "status": "failed",
        }
    )
```